**What a home-built proxy must pass along**

Devon, a platform engineer, is writing the LLM gateway that will sit between his company's Claude Desktop users and the model provider. His first draft waits for each full reply before returning it, trims metadata from responses, and swaps provider errors for friendly messages. He wants long conversations to keep working.

All three choices conflict with compaction, the way sessions in the Claude and Code tabs stay within the model's context window: they request a summary of the conversation and continue from it. For compaction to work through an LLM gateway, the gateway needs to:

1. Stream responses.
2. Return the provider's `usage` object.
3. Forward errors unchanged.

The third item matters when a request exceeds what the gateway or provider accepts. The session compacts and retries only if the provider's too-long error arrives unchanged.